People sign up for a veterinary supplier's online training through a form on the company's own site, and the events coordinator wants each sign-up to land on the Zoom event automatically. She also wants a current list of who is coming before each session.

Both needs are met by one path in the Zoom REST API, as listed in the webinars reference of the partner-built Zoom plugin in the anthropics/knowledge-work-plugins repository:

```bash
GET /webinars/{webinarId}/registrants
POST /webinars/{webinarId}/registrants
```

A registrant is a person registered for a webinar. Sending `POST` to `/webinars/{webinarId}/registrants` adds a registrant, so her developer calls it when the form is submitted. Sending `GET` to the same path lists the webinar's registrants, which gives her the attendance list. In both requests, `{webinarId}` is replaced with the ID of the training session in question.